The `CONTRIBUTING.md` file of the GitHub repository anthropics/anthropic-cli opens with a short section on documentation. It states that the documentation for `ant`, the official command-line interface (CLI) for the Claude Platform, lives at platform.claude.com/docs/en/api/sdks/cli. For anyone who wants that documentation changed, the file names one route, which is to open an issue with the suggestion.